Claude, as Anthropic describes it on its product overview page at claude.com, is "more than an AI assistant." The page calls it a helpful, intuitive and powerful collaborator that can be put to work on real tasks, not just questions. A person points Claude to the files and tools it may access, states a goal or desired outcome in plain language, and Claude gets to work. The results can be real files, such as documents, spreadsheets and slides, which the person reviews, edits and signs off on.